`claude_artifact_exported` is a Claude Compliance API activity returned by `GET /v1/compliance/activities`. It is recorded when a person exports a Claude Docs document from its page on claude.ai, saves a file from an artifact's page, or sends a Claude Docs, Sheets or Slides file to Google Drive. It is also recorded when Claude or an artifact's code exports a document through the Claude Docs connector. One export can record more than one activity, and some exports by an artifact's code are not recorded.